Default encryption on an Amazon S3 bucket for customer-owned storage, part of Enterprise Frontier Safeguards (beta), uses the bucket's KMS key to encrypt what Anthropic writes there. How the setting refers to that key matters: it has to give the key ARN. **Test setup** in the Claude Console's **Connect storage** dialog fails when the setting holds an alias name, an alias ARN, or a bare key ID instead.